**Q: I keep seeing "4D Framework" mentioned in connection with using AI at a small business. What are the four Ds?**

They are Delegation, Description, Discernment and Diligence, as taught in Claude Academy's AI Fluency for Small Businesses course.

- **Delegation** is deciding what is worth handing to AI in the first place.
- **Description** is communicating your vision so that the model can act on it.
- **Discernment** is judging what came back and feeding that judgment forward.
- **Diligence** is verifying, attributing and owning the final product.

With a sales report, for example, you choose whether to bring it to AI, explain what you want to learn, assess the response, and then check the result and take ownership of it.